**Any Markdown file can raise a plugin's reach**

A Markdown file does not need to be a skill or a command to affect how the Claude Enterprise Plugins API classifies a plugin version. If its frontmatter pre-approves tools, a version that is not `remote` gets the `reach` value `privileged`. Listing only `TodoWrite`, or any combination of `TodoWrite`, `ToolSearch`, and `AskUserQuestion`, does not trigger the rule, and leaving the value empty does not either. Adding any other tool to that list removes the exemption. The frontmatter entry to look for when reviewing the files is `allowed-tools`.